Embedding a full Zoom meeting or webinar is a different request from building a custom video session experience, and the Zoom plugin in Anthropic's knowledge-work-plugins repository routes the two apart. Its Query Routing Playbook labels the embedding case "Meeting runtime integration" and the custom case "Custom media UX runtime". A developer who wants full meetings or webinars embedded is sent by Claude to `zoom-meeting-sdk`, while one designing a custom video session goes to `zoom-video-sdk`.